**Testing a client directly against the MCP server**

Checking that client code works takes only a connection to the Model Context Protocol (MCP) server and one call against it. In Claude Academy's Python example for Claude with Google Cloud's Vertex AI, the test supplies the server's command, `"uv"`, and its arguments, `["run", "mcp_server.py"]`, then prints the tool list:

```python
async with MCPClient(
    command="uv", args=["run", "mcp_server.py"]
) as client:
    result = await client.list_tools()
    print(result)
```

The object entered by `async with` is an async context manager written for the project, the custom `MCPClient` class.